An agent that drafts lesson schedules for a driving school could stop overnight without anyone noticing, so the developer has considered writing a script that polls its state and sends him a message.

Self-hosted Claude Managed Agents can send such mail itself once the server is connected to an SMTP server. The alerts come from risk detection, and there are two cases that trigger one: a daily check finds new high-risk sessions, or risk detection pauses an agent. A pause by risk detection would therefore reach the developer's inbox with no script.

There is a prerequisite. Every server must first be upgraded to a release that includes risk detection. After that, he sets up email once on the server, and then turns on risk detection for his agents.